**Claude in Chrome side panel: reading versus driving**

The Claude in Chrome side panel, opened with the Claude icon in the Chrome toolbar, starts a Claude Cowork session directly. In it, Claude can read the tab the user is on without the Claude Desktop app. Driving a browser as part of a task is different and still needs the desktop app open. The side panel is available on all paid plans; on Enterprise, an owner must enable Claude in Chrome and Cowork in the cloud.